Getting Claude to choose a tool and no longer having to reject your own tool calls are two reliability goals, and Claude Academy gives each one a lesson: "Creating tools that Claude picks" and "Strict tool use: Stop rejecting your own calls". Together, the pair makes up the part called "Reliable calls" in the course "Tool use with the Messages API".